**Q: I was just named primary owner of a brand-new organization in Claude for Government. Can my team start using Claude right away?**

Not necessarily. In Claude for Government, a tenant administrator creates the organization and names you as its primary owner, but a few items still need to be in place before your team can use Claude. The organization setup wizard exists for this stage. It is meant for organization owners who are setting up a newly created organization, and also for owners who started earlier and are returning to finish. Open it from the setup banner in the organization admin portal by clicking **Resume setup**.